Foundry User and Cognitive Services User are examples of Azure role-based access control (RBAC) roles that satisfy the role prerequisite for Claude in Microsoft Foundry. The role is needed for the Foundry resource, the object that holds security and billing configuration and contains Claude deployments. Two other prerequisites accompany it: an active Azure subscription, and access to the Foundry portal at https://ai.azure.com/.